The Code tab in Claude Desktop is where Claude Code, Anthropic's AI coding agent, appears inside the desktop app. Claude Code is built into Claude Desktop, so an employee at a company that has rolled it out can begin in three steps: download Claude Desktop, sign in with the company account, and open the Code tab. The Claude Code communications kit presents this as a way to get running in two minutes.